**Looking at the agent toolset in the `anthropic_beta_agent` data source, I believe `default_config` has the same small shape as the `write` tool's config, just an on/off flag and a permission policy. Can you confirm?**

That's right. The `tools.agent_toolset_20260401.default_config` block of the `anthropic_beta_agent` data source, which the Anthropic Terraform provider offers for retrieving a Managed Agents agent, has two read-only attributes. One is `enabled`, of type Boolean. The other is `permission_policy`, the permission policy for tool execution, whose nested options are `always_allow`, `always_ask` and `auto`.

Those are the same two attributes found on `tools.agent_toolset_20260401.configs.write`. The paths differ by a level: `default_config` sits directly under `agent_toolset_20260401`, while `write` is nested under `configs`.